Two partners preparing for the same client meeting disagree about what the portfolio is being measured against. One assumes a written policy, the other a model. The prep document from the `/pre-meeting` skill in Anthropic's Claude for Financial Advisors plugin settles it in the Data Note, on the Reference line.

That line takes one of four forms:

```
IPS dated [date]
assigned model [name], as of [date]
stated tolerance captured by [the meeting-intelligence tool]
no stated reference on file
```

An IPS is an investment policy statement. The template requires that every figure carrying a reference, including those in the Executive Summary, names it in exactly this form. So wherever the document says a figure is within or outside the reference, both partners see the same wording that the Data Note uses.